**Plans in Claude Science**

A plan in Claude Science is something Claude may show you in the chat before it goes ahead with a task. Two situations can prompt one: the work ahead is long, or there is a choice that belongs to you. Claude may show a plan in those cases, but it is not guaranteed to do so every time. Claude Science adds plugins and interactive viewers to Claude, where Claude writes and runs code to analyze your data. This kind of plan is unrelated to subscription plans such as Pro or Team.